**We only have a handful of people to spare for an AI trial. Is it true Anthropic sees scientific writing as a good place for a small team to start?**

Yes. Anthropic's "Enterprise AI Transformation Guide for Life Sciences" calls documentation tools an ideal first investment. It means tools that turn research data, study protocols and clinical findings into structured documentation, ranging from regulatory submissions to research reports. The guide describes scientific writing as low-hanging fruit because it accelerates existing workflows without altering scientific judgment, and it notes that the work can start with a small team. When the project is done well, the guide says, it reduces researcher burnout, returns time to actual science, and shows quick ROI (return on investment).